`PDFDocument.load()` in the JavaScript library pdf-lib opens an existing PDF from its bytes so that it can be modified. The bytes can come from `fs.readFileSync`. Once loaded, `getPageCount()` returns the number of pages, `addPage([600, 400])` adds a page, and `drawText` writes on it at given `x`, `y` and `size` values. `await pdfDoc.save()` returns the new bytes for `fs.writeFileSync`. The PDF skill reference in anthropics/skills gives this example:

```javascript
import { PDFDocument } from 'pdf-lib';
import fs from 'fs';

async function manipulatePDF() {
    const existingPdfBytes = fs.readFileSync('input.pdf');
    const pdfDoc = await PDFDocument.load(existingPdfBytes);

    const pageCount = pdfDoc.getPageCount();
    console.log(`Document has ${pageCount} pages`);

    const newPage = pdfDoc.addPage([600, 400]);
    newPage.drawText('Added by pdf-lib', { x: 100, y: 300, size: 16 });

    const pdfBytes = await pdfDoc.save();
    fs.writeFileSync('modified.pdf', pdfBytes);
}
```